The maker of a subtitle timing tool is moving agent management from the Claude API to Amazon Bedrock. His old Terraform provider block pins an organization, a saved login and a custom endpoint address, and he wants to know which lines can come along.

None of those three can. When the Anthropic Terraform provider targets Claude Managed Agents on Amazon Bedrock with `platform = "bedrock"`, five arguments are unavailable: `organization_id`, `profile`, `api_key`, `auth_token` and `base_url`. He deletes them and writes the arguments that Bedrock requires:

```hcl
provider "anthropic" {
  platform       = "bedrock"
  aws_region     = "us-east-1"
  aws_account_id = "123456789012"
}
```

Authentication now comes from AWS credentials, which the provider uses to sign requests. They come from the default AWS credential provider chain. To pick a named AWS profile, he sets `aws_profile`, a different argument from the unavailable `profile`.